**Q: 4,096 tokens always seemed plenty for a compaction summary. Why would Claude Opus 5.6 return nothing?**

That limit is too tight for this model. Compaction, a beta feature of the Claude API, produces a summary of a conversation, and in Anthropic's testing Claude Opus 5.6 wrote longer summaries than Claude Opus 5.5. With `max_tokens` at 4,096, Claude Opus 5.6 frequently came back with no summary at all when the conversation was long. Raise `max_tokens` (`maxTokens` in the Java and PHP SDKs, `MaxTokens` in C# and Go) to at least 16,000. If you run at `xhigh` or `max` effort, use at least 64,000 and stream the response.